Agents, sessions and environments are three resources in Claude Managed Agents (beta) whose creation goes through create endpoints. Those endpoints are limited to 300 requests per minute for each organization. The three resources are given as examples of the category, so the limit is not necessarily confined to them. Retrieving or listing the same resources is a read operation and falls under the separate read limit of 1,200 requests per minute. Organization-level spend limits and usage-tier rate limits apply too.